A backend engineer at a logistics firm wants Claude to operate a desktop application, and she hopes to find a package she can add to her dependencies and ship by Friday. She comes across the computer-use-best-practices quickstart, titled "Computer and Browser Use with Claude", in Anthropic's GitHub repository anthropics/claude-quickstarts.

That project is not the package she hoped for. Its README opens with the caution "This is a reference implementation for instructional purposes only." The code is meant to be read, understood and modified for one's own use case. It is not meant to be imported as a library or treated as a production-ready SDK. Her practical route is to study how the project works, then adapt the parts she needs to her own application.